**`CLAUDE.MD` and `requirements.txt` in the Excel demo agent**

`CLAUDE.MD`, in the `excel-demo/agent` folder of anthropics/claude-agent-sdk-demos, holds the instructions for the Excel Agent, the Excel-specialized agent that works with spreadsheets through the xlsx skill. `requirements.txt`, in the same folder, lists the Python dependencies. That second file is the one passed to `pip install -r requirements.txt` when the dependencies have to be reinstalled.